**When I rewrite a real user message into a synthetic eval case, what changes and what stays?**

Identifying content gets replaced. The shape and difficulty of the input stay as they were, so the rewritten case still exercises your Claude app the way the original did. Simplifying a hard message while you scrub it breaks that requirement. This technique is meant for production inputs you can't use directly, either because they contain PII that can't sit in a repo or because a retention policy will force their deletion. One step comes before any use: show the rewrites to the app's owner. That holds when a coding assistant produces them too.